The `review` role is one that **Test setup** never tries. **Test setup** is the Claude Console check for customer-owned Amazon S3 storage with Enterprise Frontier Safeguards (EFS, in beta). Since the check skips this role, a pass tells you nothing about whether your AWS organization policy exception covers the IAM roles in Anthropic's AWS account whose names start with `anthropic-review-broker-`. A narrower exception has to allow `sts:AssumeRole` and `sts:SetSourceIdentity` from those roles as well as from `anthropic-storage-broker-` roles.